**Interview practice: explaining a Java tool runner setup aloud**

*Prompt from the interviewer:* "Your Java service gives Claude Opus 5.6 a document search tool that returns long text. Describe how you would wire it up with the Java SDK's beta tool runner, and how you would make the output cacheable."

**A strong answer names three pieces.** The first is an input class whose annotations describe the tool and its parameters. The second is a `BetaRunnableTool` pairing that class with a function. The third is the runner, which executes the tool whenever Claude calls it.

```java
@JsonClassDescription("Search documents for relevant information")
static class SearchDocuments {
    @JsonPropertyDescription("Search query")
    public String query;
}

BetaRunnableTool searchDocuments = BetaRunnableTool.of(SearchDocuments.class, input -> {
    String largeResult = "..."; // a long document worth caching
    return BetaToolResultBlockParam.Content.ofBlocks(List.of(
        BetaToolResultBlockParam.Content.Block.ofText(
            BetaTextBlockParam.builder()
                .text(largeResult)
                .cacheControl(BetaCacheControlEphemeral.builder().build())
                .build())));
});

void main() {
    AnthropicClient client = AnthropicOkHttpClient.fromEnv();

    BetaToolRunner runner = client.beta()
        .messages()
        .toolRunner(MessageCreateParams.builder()
            .model(Model.CLAUDE_OPUS_5_6)
            .maxTokens(1024)
            .addUserMessage("Search for information about the climate of San Francisco")
            .addTool(searchDocuments)
            .build());

    for (BetaMessage message : runner) {
        IO.println(message);
    }
}
```

*Follow-up:* "Why not return `Content.ofString(largeResult)`?"

The cache marker is set on a `BetaTextBlockParam`, so the function has to build that text block itself. `ofBlocks()` accepts a list of such blocks, which is why it replaces `ofString()` for a result you want cached.

*Follow-up:* "Could the marker go on the `tool_result` block instead?"

Not through the Java runner, which does not currently support `cache_control` on that outer block.

*Follow-up:* "Would you start with this tool or a smaller one?"

This one. Prompt caching of tool results is particularly useful when a tool returns large amounts of data, as document search does, and later API calls can draw on the cached result.